`application` is the default value of `access_type` on a Claude Platform user profile, and it is the value to use for each end customer (a vendor's customer) applying to Anthropic for zero data retention (ZDR). The field is spelled `accessType` in Java and PHP, `AccessType` in C# and Go, and `--access-type` in the CLI. After creating the profile, the vendor attributes each request for that end customer with the user profile's ID.